**Melon in the Claude marketplace**

Melon is a plugin listed in the Claude marketplace under the line "Browse music charts & your personalized music picks." Its listing describes four things a user can do in one place: explore a variety of Melon charts, receive personalized music recommendations, discover their own listening habits, and play songs directly in the Melon app.

The listing breaks this down into three capabilities. The first is looking things up, meaning detailed information about artists, albums and tracks. The second is searching for songs and playlists with the help of Melon charts and trending keywords. The third is personalization, with recommendations drawn from the songs a user loves and listens to most.

These capabilities are delivered through tools, the named operations that the plugin makes available to Claude. Among the 24 tools on the listing are four whose prefixes no other tool shares: `chart_get`, `newest_get_content`, `player_play_content` and `playlist_get_recommended`. Two more carry the `recomm` prefix and are recommendation tools, namely `recomm_dj_mallang_songs` and `recomm_similar_songs`.

One condition applies to all of this. According to the marketplace listing, the service "is currently available in Korean only." The listing goes on to say that an English version "is scheduled to be made available within this year, with an anticipated release in October." It gives October as an expected month and does not name the year.